One setting on Claude Platform on AWS that an administrator cannot switch off after enabling it is HIPAA readiness. The change is permanent and its scope is the entire organization. A company that already enabled HIPAA readiness in a different Anthropic organization does not inherit it in the Claude Platform on AWS organization, because the configuration doesn't transfer between organizations.